**My coworker says there's no point starting Claude 101 unless I pay for a subscription. I'm on the Free plan and have never used an AI assistant. Is she right?**

No, a Free account is enough to take it. The Claude 101 course on Claude Academy requires a Claude account on any plan: Free, Pro, Max, Ultra, Team, or Enterprise. You need no prior experience with Claude or with other AI assistants either.

Your coworker has a point about hands-on practice, because a few features covered in the course need a paid plan to try yourself. Cowork and Research need Pro, Max, Ultra, Team, or Enterprise, and Enterprise Search needs Team or Enterprise. Each lesson notes where such a limit applies.